**Counting Sentry events or tracking them over time**

A single total of matching Sentry events, returned as `{"count": N}`, comes from `GET /api/0/organizations/{org}/events-meta/`. Values over time need a different call: use the same parameters as Sentry's Discover event search (such as `query`, `project` and `statsPeriod`), set an `interval`, and pass one or more aggregates through the repeatable `yAxis` parameter. The sentry-api skill in Anthropic's claude-tag-plugins repository names `events-stats/` as that time-series endpoint.

```
GET /api/0/organizations/{org}/events-stats/?yAxis=count()&statsPeriod=24h
```